**Nike's fiscal year ends in May, correct? Checking what the earnings-analysis skill assumes.**

Correct. The workflow of the earnings-analysis skill, in the earnings-reviewer plugin of Anthropic's anthropics/financial-services repository, gives Nike a May fiscal year-end. It lists Nike's fiscal quarters as Q1=Jun-Aug, Q2=Sep-Nov, Q3=Dec-Feb and Q4=Mar-May. Nike's first fiscal quarter therefore covers June through August, whereas a calendar-year company's Q1 covers January through March. Nike appears in the workflow as one of several common fiscal year patterns. Claude is told to understand a company's fiscal year after it has identified the latest quarter from search, so that it interprets that quarter correctly.